**Are uploaded files inside a dashboard's or film's data export?**

*Question:* I downloaded a Claude Motion film as a ZIP through the Compliance API and figured `files/_data.jsonl` would contain everything people uploaded. I can't find the uploads. Is the export broken?

*Answer:* It is working as designed. For a Claude Motion film (`claude_motion`) or a Claude Data dashboard (`claude_dashboards`), the ZIP archive from `GET /v1/compliance/apps/code/artifacts/{artifact_id}/content` carries the Artifact's content in `files/_data.jsonl`, one JSON object per line, and that file omits uploaded files.

You may still see traces of them. A record, which is a line whose `type` is `record`, can hold an uploaded file's address, or it can hold a small image, font or sound. A film's content also includes a list of its media files, and that list is cut first if the file is cut short.